Putting one vault behind several Claude Managed Agents agents doesn't merge them into a single caller. Each agent's signed grant (a short-lived JWT) holds that agent's ID, and the access tokens are issued per agent. This works because the stored credential names the destination MCP server and leaves the caller unspecified. The credential type with this behavior is `wag`, used by workload authorization grants, a Claude API beta that organizations request access to.